**Q: We use a tool that `call-list` doesn't name. I'm guessing it can still be added, and without someone coding against the vendor's API by hand?**

A: You're right. The `call-list` skill in Anthropic's Small Business plugin describes its named connectors as "the tested paths, not a wall." When an owner wants the flow to use a tool that isn't connected or listed, the skill offers `build-connector`. That skill checks the connector directory first and otherwise connects through Zapier, never hand-building against a raw API. Once the connection exists, the tool joins `call-list` like any other optional connector, under the same approval gates: no automatic emails, no calendar blocks without owner confirmation, and no automatic updates to HubSpot deal stages.